Opening a fresh conversation, photographing something to show Claude, and dictating aloud each get a dedicated control on an Android home screen: a main chat button, a camera button, and a microphone button, in that order. Together these three make up the Claude Android widget. It needs Android 8.0 Oreo or later, and activity begun from its buttons is counted against the person's usage limit.